A market research startup lets its assistant dig into open-ended questions unattended. The founder checks spending by hand and plans to impose a five-dollar ceiling only on runs that start to look expensive.

Claude Managed Agents has a hard dollar cap per session, the optional `budget` parameter, but that plan will not work with it. A budget can be set only when the session is created. It can be changed or removed afterwards, yet never added to a session that began without one. The founder should therefore give each run a budget up front and adjust it later if needed.

The shape is `{type: "limit", max_list_cost: {amount, currency}}`, and the amount is in cents, so `"500"` is $5. In the TypeScript SDK, with `currency` holding the currency value:

```ts
const session = await client.beta.sessions.create({
  agent: agent.id,
  environment_id: environmentId,
  budget: { type: "limit", max_list_cost: { amount: "500", currency } },
});
```

A session that reaches its cap pauses in the `idle` status.